**`/insights` as a built-in plugin**

`/insights` is a Claude Code command that produces findings and advice, including suggested additions to CLAUDE.md. Version 2.1.359 (January 5, 2027) turned it into a built-in plugin, which can be switched off in `/plugin`. The same release made it write its findings and advice in the language set in `/config`, and made it show where each suggested CLAUDE.md addition should go.